Sofia is assembling a tissue atlas from public studies and has hit two snags. The studies share surprisingly few genes, and one very large study seems to swamp the smaller ones in the merged result. The troubleshooting table of the sysVI batch-correction reference, in the scvi-tools skill of the bio-research plugin (anthropics/knowledge-work-plugins), gives a cause and a solution for each.

Having few common genes is attributed to different platforms, and the solution is gene name mapping. Sofia can see how many genes two datasets share with this check from the same reference:

```python
common_genes = adata1.var_names.intersection(adata2.var_names)
print(f"Common genes: {len(common_genes)}")
```

One system dominating the integration, where a system is a technology or study, is attributed to unbalanced dataset sizes. The table's solution is to subsample the larger dataset, which in Sofia's case means her very large study.